# Which key to use when reading a project tag key

Before writing a script that reads one of your organization's claude.ai project tag keys, check the credential. You need the `read:project_tags` scope, granted on an Admin API key that is organization-level. That combination is the credential accepted by the Claude API's Get Project Tag Key endpoint, reached at `GET /v1/organizations/apps/project_tag_keys/{project_tag_key_id}`. The feature is in beta and limited to eligible Claude Enterprise organizations, and the request also has to include `anthropic-beta: ce-project-tags-2026-10-09`.